`Handlers` is the client property in the Anthropic C# SDK where refusal fallbacks, which let another model serve a refused request, are configured for platforms other than the Claude API and Claude Models on Google Cloud (Anthropic managed). It is set on that platform's client and holds a `BetaRefusalFallbackHandler` from the `Anthropic.Helpers` namespace. The example shows the shape on `AnthropicClient`:

```csharp
new AnthropicClient { Handlers = [new BetaRefusalFallbackHandler { Fallbacks = [new("claude-opus-4-8")] }] }
```

One exception applies: a `claude-sonnet-5-5` request that sends `between_tools` can't use the handler.